**Four stages of a globally traced Claude API program in Java**

Global OpenTelemetry tracing with the Anthropic Java SDK follows a fixed sequence: register OpenTelemetry, create the client, call the Claude API, then close the tracer provider. Registration goes first because a tracer provider must be in place before the first call that should be traced. It includes a propagator because OpenTelemetry for Java built in code registers none.

```java
// 1. register
OpenTelemetrySdk.builder()
    .setTracerProvider(tracerProvider)
    .setPropagators(ContextPropagators.create(W3CTraceContextPropagator.getInstance()))
    .buildAndRegisterGlobal();
// 2. client
var client = AnthropicOkHttpClient.fromEnv();
// 3. ... make calls ...
// 4. close
tracerProvider.close();
```

The method that makes this setup global is `buildAndRegisterGlobal()`.